**Returning a string from a Go MCP tool**

Suppose a tool in a Go server for the Model Context Protocol (MCP) has built a string, such as a formatted weather forecast stored in `result`, and must send it back. The handler function that runs the tool does not return the string directly. It wraps the string in `&mcp.TextContent{Text: result}`, puts that in a `[]mcp.Content` slice, and assigns the slice to the `Content` field of an `mcp.CallToolResult` from the MCP Go SDK. Two `nil` values fill the remaining `any` and `error` positions.

```go
return &mcp.CallToolResult{Content: []mcp.Content{&mcp.TextContent{Text: result}}}, nil, nil
```